PuTTY key files (`.ppk`) are a format that the OpenSSH `ssh` client doesn't read. On Windows, Claude Desktop 18.35363.0 or later handles this for SSH remote sessions: if the identity file set for a connection in the app is a `.ppk` file, the app hands `ssh` a copy of the key in OpenSSH format. The exception is a `.ppk` file that keeps the host on Claude Desktop's built-in SSH client.